Sam, a solo developer, has started writing a pile of shell scripts to test the packaged instructions he gives his agent. One script launches the test prompts, another tallies passes and failures, and he still pastes outputs into a document for a friend to look over.

Much of this already exists for Agent Skills. The `skill-creator` Skill automates much of the evaluation workflow: running evals, grading assertions (the verifiable statements about what an output should contain), aggregating benchmarks (summary statistics per configuration, such as with and without the skill), and presenting results for human review. It is available at https://github.com/anthropics/skills/tree/main/skills/skill-creator. Those four jobs overlap with what Sam's scripts and shared document were built to do. It automates much of the workflow rather than all of it, and his friend still does the reviewing.